A header value stored as `bytes` is one thing to look for before a project settles on version 1.x of the `anthropic` Python SDK. The other is a duplicate casing, meaning one header name written twice with different upper and lower case, such as `X-Region` and `x-region`. Code coming from 0.x can carry either one wherever it sets headers, so the search terms are `extra_headers`, `default_headers` and `ANTHROPIC_CUSTOM_HEADERS`.